Samira oversees build infrastructure at a games studio, where nightly jobs run long Claude Code tasks. Nobody on her team configured anything about how long a session grows before it compacts, and she wants to know what governs that moment.

The setting involved is the auto-compact window, the size that determines when a session compacts. When no auto-compact window has been set, sessions started with `claude -p` (Claude Code's non-interactive mode) and Agent SDK sessions use `auto`. The `auto` value is a size that Anthropic tunes per model.

For Samira's jobs, this means the compaction point follows the model in use, with no configuration on her side. The default holds only while the window is unset. Setting the auto-compact window in Claude Code settings opts out of `auto`.